**Who runs Canto, and what has he changed there with Claude?**

Wain Kellum is the CEO of Canto, the digital asset management software company, and he joined in August 2022. Anthropic's "Voice of the CEO" customer story says that since then he has moved Canto toward an agentic operating model, meaning one in which AI agents carry out part of the company's work. Canto built its own agents on Claude, and the story lists four things they do: perform go-to-market (GTM) functions, handle half of the support tickets, commit code, and close out manual work in finance.